When an Etsy seller wants to upload a listing video, replace one or remove one, or has a question about what video Etsy accepts, the Bulk Photo & Video Upload for Etsy plugin for Claude has a skill intended for the request. It can attach a video from the computer or from a link, or exchange the existing video for another. That skill is add-listing-videos.